A junior developer at a theater is adding a subtitles toggle to an online table-read tool. He wrote his handler to read a property off an object, and the value keeps coming back undefined.

The cause is the argument's shape. Three caption events in the Zoom Video SDK for Web pass a plain boolean to the handler instead of a payload object. `caption-enable` fires when captions are enabled or disabled and passes `isEnabled`. `caption-language-lock` fires when the language is locked or unlocked and passes `isLocked`. `caption-host-disable` fires when the host disables captions and passes `isDisabled`. The handler should use the argument directly.

```typescript
client.on('caption-enable', (isEnabled: boolean) => {});
client.on('caption-language-lock', (isLocked: boolean) => {});
client.on('caption-host-disable', (isDisabled: boolean) => {});
```

These signatures come from the events reference in the partner-built Zoom plugin for Claude.